**Q: What's the safe way to carry history into a fresh message thread with different tools on Claude Sonnet 5.6? The history includes thinking.**

Remove every `thinking` block and every `redacted_thinking` block from the conversation before sending it. Message threads are a beta feature of the Claude Messages API that keeps a conversation server-side, and changing `tools` or `system` means starting a new thread with the full conversation. On Claude Sonnet 5.6, and on several other models such as Claude Opus 5.6 and Claude Haiku 5.5, that change invalidates the existing thinking blocks, which can make the create request return a 400. With both block types omitted, you avoid that error. The cost is that the model produces its answer without the earlier reasoning.